Analysts at a travel booking site search events by IP address and browser, but the developer's converter nested everything about the person under one object. The events come from Compliance API Security posture activities, which Anthropic maps to Open Cybersecurity Schema Framework (OCSF) 1.6.0.

The mapping spreads a `user_actor` across three OCSF objects. `actor.user_id` goes to `actor.user.uid`, `actor.email_address` to `actor.user.email_addr`, `actor.ip_address` to `src_endpoint.ip`, and `actor.user_agent` to `http_request.user_agent`. With sample values, that part of the event reads:

```json
{
  "actor": {
    "user": {
      "uid": "user_01TuVwXyZaBcDeFgH2JkLmN4",
      "email_addr": "admin@example.com"
    }
  },
  "src_endpoint": { "ip": "192.0.2.34" },
  "http_request": { "user_agent": "ExampleBrowser/1.0" }
}
```

Those four mappings apply only when `actor.type` is `user_actor`. A `system_actor` has its own single mapping: `actor.service` goes to `actor.app_name`. The converter should branch on the actor type and fill only the matching attributes.